Cosmos by Harness is a product listed in the Claude Marketplace on claude.com, where it carries two labels: "Software factory platform" and "Powered by Claude". According to the listing, it is a software factory that carries engineering work all the way from a ticket to production. The work is done by agents acting autonomously, while humans stay in the loop. The listing's tagline reads: "Your software factory, ticket to production with agents working autonomously and humans in the loop."